**Q: I'm new to Claude Code plugins. Is a slash command just a standalone prompt, or can it work with the other parts of my plugin?**

It can work with them. A slash command is a Markdown file containing a prompt that Claude executes when the command is invoked. The command-development skill of the plugin-dev plugin, in the GitHub repository anthropics/claude-plugins-official, teaches that commands can integrate with other plugin components to build powerful workflows. It covers three kinds of component. A command can launch a plugin agent for a complex task, it can use a plugin skill for specialized knowledge, and it can be designed to coordinate with plugin hooks, which execute automatically on tool events. The skill also shows one command combining agents, skills and scripts in a single multi-component workflow.